**Four named `reason` values under `unreadable` (Inference hooks file frames)**

`damaged`, `encrypted`, `legacy_binary`, and `too_large` explain why Anthropic couldn't read a Microsoft Purview label when `sensitivity_labels.type` is `unreadable`. `damaged` means the file is damaged. `encrypted` means it is encrypted or rights-protected, though some such files don't give this reason. `legacy_binary` means an older binary Office format with no readable label; an old file whose label is readable gives `found`. `too_large` means the label data, or the structure holding it, takes more than the read allows, regardless of the organization's file size limit. File checks are a Claude Enterprise beta.